# How to keep a local session record in sync

An application often mirrors each Claude Managed Agents (beta) session in one database row. Session events call for different write operations, and choosing the wrong one corrupts the row.

1. **Overwrite the status** on `session.status_running`, `session.status_idle`, `session.status_rescheduled` or `session.status_terminated`. For idle, store `stop_reason` as well (`stopReason` in Java and PHP, `StopReason` in C# and Go). Rescheduled means the session met a transient error and is retrying automatically.
2. **Keep thread status elsewhere.** The four `session.thread_status_*` events (`running`, `idle`, `rescheduled`, `terminated`) mirror the session set, including `stop_reason` on idle and automatic retry on rescheduled, but they describe one thread.
3. **Patch on `session.updated`.** The event holds only the fields that an update request changed and fires when there is at least one. Mark the new values as pending, because they apply on the next turn.
4. **Replace totals on `session.usage`.** Its usage totals and tracked list cost are cumulative for the session, so adding successive snapshots overcounts. Leave the budget column empty when the session has no budget. A budget amount is in cents: "500" is $5.
5. **Append on `session.error`.** Save the typed `error` object (`Error` in C# and Go) with its `retry_status` (`retryStatus` in Java and PHP, `RetryStatus` in C# and Go).
6. **Close on `session.deleted`.** Deletion ends any active event stream, and no event follows it. Record it separately from `session.status_terminated`, which comes from archiving or from an unrecoverable error.